**Write actions in the Microsoft 365 connectors**

Write actions are the Microsoft 365 operations in which Claude changes or sends something: sending mail, managing drafts and calendar events, working with files, and sending Teams messages. In Claude Desktop on third-party inference, both the Anthropic-hosted remote connector and the local connector built into the app offer them, depending on the write scopes approved in Microsoft Entra. With the remote connector, those scopes are on Anthropic's connector app, and administrators control write actions in Microsoft Entra or with the `toolPolicy` setting.